**Q: Which fields go in `auth` for Workload Identity Federation on the Claude apps gateway? Is `workspace_id` mandatory?**

On a `provider: anthropic` upstream in `gateway.yaml`, set three fields: `federation_rule_id`, `organization_id`, and `identity_token_file`, the path to your workload's mounted OIDC JWT.

```yaml
upstreams:
  - provider: anthropic
    auth:
      federation_rule_id: ${ANTHROPIC_FEDERATION_RULE_ID}
      organization_id: ${ANTHROPIC_ORGANIZATION_ID}
      identity_token_file: /var/run/secrets/anthropic/id-token
      # workspace_id: wrkspc_...       # required if the rule covers >1 workspace
      # service_account_id: svac_...   # optional expected-target check
```

`workspace_id`, a value of the form `wrkspc_...`, is conditional: it's required when your federation rule covers more than one workspace. `service_account_id`, of the form `svac_...`, is optional and serves as an expected-target check. The gateway exchanges the JWT for a short-lived bearer, which it refreshes automatically.